**Fear of losing Claude after the pilot**

One staff member's biggest worry during a humanitarian organization's Claude pilot was that the tool might go away once the pilot ended. The person worked in monitoring, evaluation, and learning (MEL) at Prosper Global. The remark was passed on by Nayid Orozco, Prosper Global's AI Solutions and Delivery Manager, who called it "the reaction that stuck with me" and took such a complaint as a sign of "how embedded it had become." His recollection appears in the Claude customer story about Prosper Global.